At an industrial robotics manufacturer, engineering manager Ruben is drafting a proposal. His group's custom toolchain lives on the internal network, and he wants Claude Code sessions to run there too. His director asks two questions: is this option meant for a group like theirs, and what will it demand of their staff?

The option is self-hosted environments, a Claude Code public beta announced on Aug 6, 2026 that runs sessions on infrastructure the organization owns. According to Anthropic, self-hosting is for teams whose network, tooling, or compliance requirements call for it, so Ruben can point to his network and tooling situation. Anthropic also says that it needs a team to own setup and upkeep, so the proposal should name who takes on both jobs. For most enterprises, Anthropic still recommends the hosted offering, which leaves nothing to run or maintain.